**Meetings on weak hardware**

Marcus looks after IT for a community college whose library computers are old and underpowered. Students join Zoom sessions through a web page built with the Zoom Meeting SDK, and he wants to tell the developer what to lighten, since new hardware isn't coming soon.

The Zoom plugin for Claude, found in Anthropic's knowledge-work-plugins repository, covers this case in the reference "Web: Performance and CPU (Meeting SDK)". For constrained machines it recommends two things: reduce unnecessary UI overlays, meaning interface elements layered over the meeting, and avoid heavy background effects.

The reason lies in the same reference's warning that browsers combined with multi-video rendering are CPU-heavy. It also says to clarify the target devices, naming low-end laptops, thin clients and mobile browsers. Marcus describes the library machines to the developer and asks for unneeded overlays and heavy background effects to be removed.